**Q: I'm new to this. Which calls actually control Zoom Virtual Agent on my web page, and when am I supposed to make them?**

Five control calls appear in the web lifecycle given by the Zoom plugin's virtual-agent skill (the Zoom plugin is a partner-built plugin for Claude): `open`, `close`, `show`, `hide` and `endChat`. They are executed in step 4 of six, after event listeners have been registered. By then the page has injected the script with its API key and env, waited for `zoomCampaignSdk:ready` or `waitForReady()`, and set up its listeners. Four of the names, `open`, `close`, `show` and `hide`, are also event names in the same skill, while `endChat` does not appear among the events.